`data_complete` is a boolean on the pulse day record, the daily per-site row written by `morning-plant-pulse` in Anthropic's claude-for-manufacturing plugin. It is true only when the planning, production output and downtime exports each cover the whole production day. When it is false, the contract has the reader plot a gap for every null metric on that day and plot the non-null metrics marked partial. The reader also leaves the day out of week-over-week averages and says how many days each average rests on.